Marisol runs a small ceramics studio and is about to sign up for Claude to help draft product descriptions. She has two inboxes: a personal address she has kept for twelve years, and an address tied to a six-month residency at an arts center that will be shut off when the residency ends. She assumes she can start with the residency address and swap it later.

That swap is not available. At this time, the email address associated with a Claude account cannot be changed. Whoever creates a Claude account should pick an address they will have long-term access to, which for Marisol means her personal inbox. Using Claude under a different address later would mean a new account, plus cancelling any paid plan, unlinking her phone number and deleting the old account.